**Recognizing verified messages between cloud sessions (TypeScript Agent SDK)**

Claude Code cloud sessions message each other through a server-side tool called `send_message`, which is separate from the cross-session `SendMessage` tool. Such a message arrives in the receiving session as a task notification. Whether it gets a label depends on a server check: Anthropic servers must confirm that sender and receiver are in the same private group of sessions. Deliveries without that confirmation carry no `subkind` on their `origin`. Confirmed ones are marked, from Claude Code v2.1.224, with the TypeScript Agent SDK subkind `peer-send-message`.

```typescript
{ kind: "task-notification", subkind: "peer-send-message" }
```